`maxAgeMs` is an optional integer, in milliseconds, that poll, push and webhook delivery all accept next to `cursor` in the MCP Events extension (SEP-3415, Final, created 2026-10-05). With it, the server starts replay at whichever is later: the supplied cursor or `now − maxAgeMs`. A host that was offline for a week can send its persisted cursor with `maxAgeMs: 300000` and receive at most the last five minutes. The parameter is ignored when `cursor` is `null`, which already means "now", and for event types without replay support.